On both AWS and Google Cloud, a customer can pick between a Claude platform run by Anthropic and one run by the partner. For AWS, the Anthropic-operated option is Claude Platform on AWS and the partner-operated one is Amazon Bedrock, whose documentation covers Claude in Amazon Bedrock (`bedrock-mantle`) and Claude on Amazon Bedrock (`bedrock-runtime`). For Google Cloud, the label tells them apart: Claude Models on Google Cloud (Anthropic managed) versus Claude Models on Google Cloud (Google managed). On Microsoft Azure, the platform is Microsoft Foundry, which Anthropic operates.